**Would one wildcard import cover it?**

*Tidying up a file:* My Anthropic Java SDK tracing code uses `RequestOptions`, `OpenTelemetryOptions`, `OpenTelemetryRequestOptions` and `OpenTelemetryContentMode`. I guessed they share a package, so could a single wildcard import handle all four?

They don't share one. `RequestOptions` is in `com.anthropic.core`. The three classes whose names start with `OpenTelemetry` are in `com.anthropic.core.opentelemetry`. A wildcard on either package alone would miss something, so you need imports from both. Written out explicitly:

```java
import com.anthropic.core.RequestOptions;
import com.anthropic.core.opentelemetry.OpenTelemetryContentMode;
import com.anthropic.core.opentelemetry.OpenTelemetryOptions;
import com.anthropic.core.opentelemetry.OpenTelemetryRequestOptions;
```

Note that the `opentelemetry` package segment is all lowercase.